**Q: The complaint was that MCP tools couldn't return arrays. Why not add arrays and stop there?**

A: The authors of Model Context Protocol (MCP) proposal SEP-2106 (created 2026-01-06, Final) considered that an incomplete solution. Extending `structuredContent`, a tool result's structured field, to arrays would have left the root cause in place: schema types were artificially restricted to `type: "object"`. Allowing any valid JSON Schema instead enables the full power of JSON Schema 2020-12, matches the specification's claim of JSON Schema support, and gives a consistent approach rather than a piecemeal fix.

So `outputSchema` accepts any valid JSON Schema 2020-12 object, and `structuredContent` accepts any conforming JSON value. One restriction remains: `inputSchema` still requires `type: "object"`, because tool arguments are always objects.